By default, the journal path in Anthropic's Python orchestration mode example is `orchestration_journal.json`. The example fans tasks out to parallel subagents through the Claude API, running on `claude-opus-5-6` with a 600-second request timeout. Pointing the journal somewhere else takes no code edit, because the file first reads the environment variable `ORCH_JOURNAL`:

```python
JOURNAL_PATH = os.environ.get("ORCH_JOURNAL") or "orchestration_journal.json"
MODEL = "claude-opus-5-6"
REQUEST_TIMEOUT_SECONDS = 600
```